**Q: After I create the agent for the Slack Managed Agents quickstart, how does the server find out which agent and environment to use?**

Through a lockfile named `claude-lock.json`. In the Slack × Claude Managed Agents quickstart from anthropics/claude-quickstarts, you run this `ant` CLI command:

```bash
ant apply agents environments
```

It shows a plan, waits for your approval, creates the agent and the environment, and records both IDs in `claude-lock.json`. On the server side, the bridge's `src/resources.ts` reads the agent and environment IDs from that file. Where the lockfile has no entry, `src/resources.ts` falls back to `CLAUDE_*_ID`. The lockfile therefore comes first, and the fallback applies only to a missing entry.